The branch `as-tool-diagnostics` (commit 52251d4) holds the v1 change in the support-desk "as-tool" example run of anthropics/single-agent-loop-kit, in which the `diagnostics` subagent is called as a tool. Claude Code did the work, but the person running the session chose this change. It was item 4 of the worklist and was taken first. The variant was compared with `baseline`, at commit 0610370.